Nine terms get checked in every Data Processing Agreement, whichever party drafted it. The list opens with roles and processing scope, continues through subprocessors, security measures, breach notification and audit rights, and ends with international transfers, deletion/return and liability. Together they form the core-terms step of the term-by-term review in dpa-review, a skill that Anthropic publishes within the privacy-legal plugin of its claude-for-legal GitHub repository.